Lower latency on a first, user-visible request is the purpose of pre-warming the Claude API prompt cache, which is done by sending `max_tokens: 0` so that the cache gets written and nothing is generated. Chat, voice and other interactive products benefit, while background jobs are not a case where it is worth the cache-write charge. There is also one route that cannot deliver the warm-up at all. If the zero-token request is placed within a batch, the API rejects it with `invalid_request_error`, because Message Batches cannot carry a pre-warm.